**What's the difference between `connect` and the `events` commands in `ant` when talking to a Claude Managed Agents session?**

`ant beta:sessions connect` is the chat command, and it works only in an interactive terminal. Use it when a person is at the keyboard, for example when trying an agent on a self-hosted Docker Compose server.

Where no interactive terminal exists, split the exchange in two. `ant beta:sessions:events send` delivers your message to the session, and `ant beta:sessions:events list` lets you read the reply. That pair suits a coding agent that runs commands on someone's behalf. On a self-hosted server, each of these commands also needs `ANTHROPIC_BASE_URL` and `ANTHROPIC_API_KEY` set for your server, since `ant` otherwise calls the hosted service.